**Letting a Claude organization send and save files through connectors**

Members of a Team or Enterprise organization cannot exchange files with connected apps until an Owner or Primary Owner enables the beta feature. Any change is organization-wide and does not unblock connector tools that were blocked. Chats additionally depend on "Chat and Cowork unified," found in Organization settings > Capabilities, and users should begin a new chat or Claude Code session afterward. The two switches, which can be enabled singly or together, are "File uploads to connectors" and "File downloads from connectors," under File transfers in Organization settings > Connectors.